**The cost of repeating a 50,000-token parts catalogue**

A bicycle retailer's shopping assistant begins every request to Claude Sonnet 5 with the same 50,000-token catalogue. At the base input rate of $2 per million tokens (MTok), that is $0.10 each time, before the customer's question is even counted.

Prompt caching fits: the repeated content is written to a cache, then read back at a lower price. On Claude Sonnet 5 the rates are:

| Operation | Price / MTok | For 50,000 tokens |
| :-- | :-- | :-- |
| 5-minute cache write | $2.50 | $0.125 |
| 1-hour cache write | $4 | $0.20 |
| Cache read | $0.20 | $0.01 |

Writing costs more than plain input, so the saving comes from the reads, priced at 10% of the base input rate. That percentage holds for Claude Sonnet 5 and differs on some other models, so the developer should recheck it after any switch.